A case manager has a thin, hastily written provider summary and worries that details pulled from it may be unreliable. The Prior Authorization Review skill in the anthropics/healthcare repository puts a number on that worry. During clinical data extraction in its Intake & Assessment subskill, overall confidence is calculated as the average of the extraction confidence scores. If that average is below 60%, the skill tells Claude to warn the user about low confidence.

The figure appears in the summary Claude displays after extraction: "Clinical data extracted (Confidence: [X]%) - Found chief complaint, [count] key findings, [count] prior treatments". The extraction confidence also appears in the audit justification document, `outputs/audit_justification.md`, both in the clinical evidence summary and among the quality metrics of the audit trail.